**Prerequisites for Agent Skills in the Claude API**

Agent Skills, which extend Claude with expertise for tasks such as creating documents, have four starting requirements in the Claude API:

- A Claude Console account. Sign up at platform.claude.com, or sign in to an existing account.
- A way to authenticate, such as signing in with the `ant` CLI or setting an API key.
- A client SDK for your language, or `curl` and `jq`.
- Basic familiarity with making API requests.